Reading through the comparable deals that Claude found in his CRM, an enterprise seller named Rahul notices that one customer looks almost exactly like his prospect. The summary line isn't enough for him. He wants the whole story of that sale, and would normally open every record and note by hand.

He can instead continue the same conversation and ask Claude to pull the full CRM details of that closest match. A prompt like this works: "The Meridian Health deal looks most similar to what I'm working on. Pull the full details from my CRM: all the notes, timeline of activities, who was involved, how the deal progressed through stages, and final contract terms." This follow-up comes after Claude has found comparable deals, and it relies on the connected CRM, such as HubSpot or Salesforce, for the data.